**Quiz with answers: Claude prompt caching**

**1.** A Claude Messages API response contains the object below inside `usage`. What value does `cache_creation_input_tokens` have?

```json
"cache_creation": {
  "ephemeral_5m_input_tokens": 300,
  "ephemeral_1h_input_tokens": 4200
}
```

*Answer:* 4500. The `cache_creation` object splits the tokens written to the cache by lifetime, and `cache_creation_input_tokens` is the sum of its values.

**2.** In that application, every `cache_control` object includes `"ttl": "1h"`, and the requests use the web search server tool. Where could the 300 five-minute tokens have come from?

*Answer:* From the tool. Server tool results are cached automatically, so `ephemeral_5m_input_tokens` writes can show up that the developer never asked for.

**3.** A prompt begins with a fixed style guide and ends with a question that differs on every request. The only breakpoint, meaning the block marked with `cache_control`, is the question. Will the lookback notice that the style guide never changes and reuse it?

*Answer:* No. The lookback searches earlier in the prompt, but all it can locate are entries that earlier requests wrote at their own breakpoints. No request placed a breakpoint at the end of the style guide, so nothing is there to find.

**4.** Two unrelated companies both copy a popular prompt template character for character. Does the second company's first request benefit from the first company's cache?

*Answer:* No. Caches never cross between organizations, however identical the prompts are, so the second company has to write its own entry.